A full picture of iMessage access in Claude Code covers three things: which direct-message policy is active and what it means in one line, how many senders are allowed and under which handles, and, only under the `pairing` policy, how many pairings are pending and their codes. A concrete next step based on that state closes the summary. These are the instructions Claude receives from the iMessage plugin's `/imessage:configure` skill.